`version` is a top-level field in both files of an Anthropic SDK profile: the config file and the credentials file. Its value is a string in `major.minor` format:

```json
"version": "1.0"
```

The SDK writes the field automatically. When a config is authored by hand and `version` is left out, the SDK treats that file as the current version.